Unjust enrichment / quantum meruit appears in the claim-chart skill of Anthropic's claude-for-legal repository with a baseline from the Restatement (Third) of Restitution and Unjust Enrichment. The elements are a benefit conferred upon the defendant by the plaintiff, defendant's knowledge of the benefit (in some jurisdictions), and defendant's acceptance and retention of the benefit under circumstances making it inequitable to retain without payment. The template warns that elements and availability vary significantly. Some jurisdictions require the absence of an adequate legal remedy, and some do not recognize a standalone claim when a valid contract governs the same subject matter.